Suppose a discounted cash flow model implies an EV/EBITDA (enterprise value to EBITDA) of 25x while comparable companies trade at 12x. A gap of that kind between the implied multiple and the peer median calls for an investigation into the reason. The 25x-versus-12x case is the example given in the cross-check step of the DCF command, which belongs to the financial-analysis plugin in Anthropic's GitHub repository anthropics/financial-services.